# Side by Side: Amazon Bedrock and Claude Platform on AWS

Two routes to Claude have an AWS connection, and their names invite confusion. They differ in the model strings they take and in who schedules model retirement.

| | Amazon Bedrock | Claude Platform on AWS |
| --- | --- | --- |
| Claude Fable 5.2 | `global.anthropic.claude-fable-5-2` | `claude-fable-5-2` |
| Claude Opus 5.6 | `global.anthropic.claude-opus-5-6` | `claude-opus-5-6` |
| Claude Sonnet 5.6 | `global.anthropic.claude-sonnet-5-6` | `claude-sonnet-5-6` |
| Claude Haiku 5.5 | `anthropic.claude-haiku-5-5` | `claude-haiku-5-5` |
| Lifecycle dates | Set by Bedrock | Anthropic's first-party lifecycle |

The right-hand column repeats the Claude API IDs. Where the Claude API has an alias for a model, Claude Platform on AWS uses the dateless form. Among the platforms that offer the latest models, Bedrock alone departs from the Claude API naming.

The Bedrock column needs careful reading, because the Haiku 5.5 entry lacks the `global.` prefix that the other three carry. Bedrock has two endpoints that matter for IDs. The listed value is normally the ID on bedrock-mantle, but a model that Bedrock serves only through bedrock-runtime is listed by its inference profile ID.

Bedrock also gives a choice of routing for Claude Sonnet 4.5 and later models. Global endpoints route dynamically, and regional endpoints guarantee how data is routed.

A team that moves a Claude Opus 5.6 service from Bedrock to Claude Platform on AWS has two things to update. The model string shrinks to `claude-opus-5-6`, and the retirement calendar to watch becomes Anthropic's own instead of Bedrock's.